The context window on Claude Models on Google Cloud (Google managed) depends on the model. Claude 4.6 and later models get 1M tokens, as does Claude Mythos Preview. Every other Claude model on the offering has 200k tokens. A second limit applies separately: Google Cloud's Agent Platform caps a request payload at 30 MB. Requests carrying large documents or many images might reach that size cap while still under the token limit.